Finding the bugs in a pull request, proving them and fixing them can be split across several agents on Claude Managed Agents, one per step. In the cookbook that takes this approach, an agent receives only the built-in tools its step requires, the two versions of the code are mounted as session resources, and a budget limits each session. The notebook is `CMA_review_pull_requests.ipynb` in `anthropics/claude-cookbooks`.